To display a case from an eval of a Claude app, the report has to know which prompt ran, how to group it, how the response ended, how it scored and which model answered. The `/claude-api build-eval` layout supplies these in one JSON object per case. Identity comes from `prompt_id` and the complete `prompt` text, grouping from the ordered `tags` list, the ending from `stop_reason` and `status`, the score from `grade`, and the responder from `model`. Any selected side-channel metrics, such as latency, sit alongside them. These objects are the lines of `results.jsonl`.